# Subagents in Claude Code: what they give and what they take

A subagent is a helper to which Claude delegates part of the work in a Claude Code session. Broad searches of a codebase can go to the built-in Explore agent, and side tasks can be forked off while fork mode is on, which is the default. The subagents Claude starts run in the background by default, so the main conversation does not stall while they work. When Claude handles a task itself and you would have preferred delegation, say so in your prompt.

Delegation pays off in four situations:

1. Independent pieces of work can run at the same time, so the whole task finishes sooner.
2. Long output, such as a full test run or a wide search, stays out of the main conversation, where it would otherwise be carried along for the rest of the session.
3. A review comes from an agent that has not seen how the code was written.
4. A task gets fewer tools than the main session has, as with a reviewer that can read but not edit.

The price is mostly tokens. Each subagent sends its own requests, and those count against the same usage as the main conversation. Time can be a cost too: a fresh subagent must first collect context that your conversation already held, so it can finish later than doing the job in place would have. By default it is also the same model as the main session, or a smaller one. Expect parallelism or a fresh pair of eyes from it, but not a smarter answer.

Background subagents keep sending requests while you are not typing. So do a `/loop` and the check that a goal runs after every turn, and all three deserve watching when cost matters.